**Would asking our Owner to raise the upload size setting get rid of these in Inference hooks?**

```json
{ "type": "unreadable", "reason": "too_large" }
```

No, that setting is unrelated. The object shown is `sensitivity_labels` from a file frame, the request your AI security server gets when a file check (beta) covers an upload. Here `too_large` describes the Microsoft Purview label read: the file's label data, or the structure that holds it, takes more than that read allows.

It has nothing to do with your organization's file size limit, so changing **Largest file size (MB)** doesn't address it. Handle it as a file that can hold a label but whose label Anthropic couldn't read. Inference hooks are available only to Claude Enterprise organizations.